Priya, a backend developer, is watching Claude Code work through a long test run when she notices she forgot to mention one requirement. She wants Claude to get her message right away, but she does not want to lose the work that is already running.

The action she needs is send now, triggered with ctrl+enter or with ctrl+x ctrl+s. Claude Code 2.1.281 changed what send now does to work in progress: running tools are moved to the background instead of the turn being cancelled. On that version, Priya types her extra requirement and presses ctrl+enter. The tool running her tests moves to the background, and the turn is not cancelled, which is what send now did before the change.